Suppose a team reaches Claude through an SDK on a model or platform where the API can't retry a refusal for them. Another team wants one piece of configuration to apply to all of a client's requests. A third wants control over which models take over after a refusal, with every conversation staying on the model that replied. Each of these needs points to client-side fallback, the beta SDK middleware that retries refused requests on listed models.